**Change retry count in the Anthropic C# SDK? Globally and for one call.**

Use the `MaxRetries` property. The default is two retries (three attempts in all). To change it for every Claude API request a client makes, set it at construction:

```csharp
using Anthropic;

AnthropicClient client = new() { MaxRetries = 3 };
```

For a single call, go through `WithOptions`, which applies modified options without affecting the original client:

```csharp
var message = await client
    .WithOptions(options =>
        options with { MaxRetries = 3 }
    )
    .Messages.Create(parameters);
```

In this snippet, `parameters` is your `MessageCreateParams` instance. The `with` expression builds the modified options, and later calls made directly on `client` keep its own retry setting.